Mei, a new designer on a product team, wants to see which plugin collections her claude.ai account offers that she hasn't yet set up in Claude Code. She tried the JSON listing and found only the ones she already has.

The text listing is the one to use:

```bash
claude plugin marketplace list
```

If her terminal sessions sync plugins from her claude.ai account, this output ends with a `From claude.ai:` section, which requires Claude Code v2.1.273 or later. It names the marketplaces, the places plugins are installed from, that claude.ai lists for her account and that she hasn't added. Both git-based and hosted ones appear there.

The `--json` output covers configured marketplaces only and leaves that section out, which explains her first result. To add a hosted marketplace from the section, she passes its printed name to `claude plugin marketplace add --claudeai`.